**Q: After the turn that defines a beta server tool inline, can I trim my headers back down to just the inline tools one?**

Keep both. On the Claude Messages API, `inline-tools-2026-09-15` is the beta header that lets a `tool_addition` block in a system message define a tool by value. It doesn't stand in for the headers of dated tool types, which keep their own.

When a server tool that you define by value requires a beta header of its own, that header has to go on every later request in the conversation, not only on the request that introduced the tool. In the Anthropic Python SDK, add the tool's header to the `betas` list you pass to `client.beta.messages.create`, next to `inline-tools-2026-09-15`, and leave it there for the rest of the conversation.